Whether a target can assign an agreement, and what a change of control of the target requires, are each sorted into five categories in one sample diligence grid. Three values appear in both lists: `silent`, `consent_required` and `consent_not_unreasonably_withheld`. Change of control adds `automatic_termination` and `notice_only`, while assignment restrictions add `freely_assignable` and `assignable_to_affiliates`. These option lists come from the example M&A diligence schema in the tabular-review skill of Anthropic's corporate-legal plugin, in the claude-for-legal repository.